**I assumed the Checkatrade plugin for Claude was only for plumbers and electricians. Is that right?**

No, it covers far more. The Checkatrade plugin connects Claude to what its listing calls "the UK's trusted network of vetted, reviewed tradespeople." Plumbers and electricians are in it, along with builders, handymen, roofers, plasterers, carpenters and joiners, painters and decorators, tilers, kitchen and bathroom fitters, locksmiths, gardeners and landscapers. Gas Safe registered heating engineers are included too, and the listing adds "many more trades" beyond the ones that it names. The words "trusted," "vetted" and "reviewed" are the listing's own description of the network.